The ToolUniverse integration for Claude serves research scientists and academics in four ways. They can accelerate hypothesis generation, automate literature reviews, perform complex multi-database analyses, and scale their research capabilities to emerging experimental and AI-human collaboration platforms. The integration provides 600+ vetted scientific tools and is available as a desktop extension in the Claude Desktop App.